**`UserPromptSubmit` can't replace the prompt**

`UserPromptSubmit` is a per-turn Claude Code hook event tied to the prompt a user submits. Unlike `PreToolUse`, which can swap a tool's arguments, it has no way to replace the prompt. As far as content goes, it only injects `additionalContext`, a string Claude reads alongside the prompt:

```json
{
  "hookSpecificOutput": {
    "hookEventName": "UserPromptSubmit",
    "additionalContext": "The deployment target is production"
  }
}
```